Gabriel heads the Claude deployment for a manufacturer's European subsidiary. He wants a script to tidy up team membership lists, and he assumes that a credential made inside his subsidiary can touch only its own teams.

That assumption is wrong under centralized management, the beta on Enterprise plans that places child organizations like his under a company-level parent organization. In a Claude Enterprise child organization, the primary owner can create API keys with `read:org_audit` or the group scopes (`read:rbac_groups` and `write:rbac_groups`) for their own organization. These keys still reach all of the parent's groups.

Groups are collections of users who share the same roles, and they live at the parent. Gabriel, as primary owner, can create the key, but he writes the script to name exactly the groups it should change.